A company that builds on Claude Platform and wants to extend Anthropic's safeguards offering to its own customers should look at Enterprise Frontier Safeguards (EFS). Since December 17, 2026, offering EFS onward has been possible in beta. It is not open to every company or every customer, because only approved companies can offer it and only their eligible customers can receive it.